To construct SQL queries, API calls or regex patterns in an interactive HTML page, the matching template is Data Explorer. When the goal is instead to explore visual components like buttons, cards and typography, the one to pick is Design Playground. Both templates are built into the Playground plugin from the Claude marketplace, which produces self-contained explorers with visual controls and a live preview panel.